**I finished the "Connect workload" wizard in the Claude Console and have a pile of IDs. How does the Anthropic SDK in my Kubernetes pod learn about them?**

It reads them from the container's environment. For Workload Identity Federation (WIF), which exchanges the pod's projected service account token for an Anthropic access token, the pod spec sets five variables:

```yaml
env:
  - name: ANTHROPIC_IDENTITY_TOKEN_FILE
    value: /var/run/secrets/anthropic.com/token
  - name: ANTHROPIC_FEDERATION_RULE_ID
    value: fdrl_...
  - name: ANTHROPIC_ORGANIZATION_ID
    value: 00000000-0000-0000-0000-000000000000
  - name: ANTHROPIC_SERVICE_ACCOUNT_ID
    value: svac_...
  - name: ANTHROPIC_WORKSPACE_ID
    value: wrkspc_...
```

The first variable holds the path where the projected token is mounted, not the token itself. The other four identify your federation rule, organization, Anthropic service account and workspace. `ANTHROPIC_WORKSPACE_ID` is required when the rule covers multiple workspaces.